**Who encodes the PDF: you or the CLI?**

A document block with a `base64` source carries the PDF in encoded form, and from the shell that encoding is handled by the Anthropic CLI. Any binary file named with a leading `@` is converted automatically, so this block can sit in the `content` list of `--message` on `ant messages create`:

```yaml
{type: document, source: {type: base64, media_type: application/pdf, data: "@./scan.pdf"}}
```

If the encoding must be chosen explicitly, text is forced with `@file://` and base64 with `@data://`.